Which tools belong on the server? Ingrid is preparing a machine for an orchard's irrigation-analysis agent, whose scripts used to lean on language runtimes and a database that were always present in Anthropic's containers. She never installed any of them herself.

They came with the cloud environment. In Claude Managed Agents (beta), each cloud session gets a fresh Linux container with common languages, databases, and utilities preinstalled. A self-hosted sandbox does not receive those runtimes and packages. Its software is whatever the worker provides, the worker being the program Ingrid runs to carry out the agent's bash and file tool calls.

She should list every runtime, package, and utility the scripts call and make each available through her worker. If the tools have no need to run on the orchard's hardware, staying in a cloud environment is simpler, and she can choose extra packages to install there.